**Getting less deliberation after an upgrade from Claude Fable 5.1**

A developer who wants quick, direct answers may have written "answer directly without deliberating" into a prompt. That wording usually works on Claude Fable 5.1, but Anthropic's tests showed the next version continuing to think despite such a line whenever effort was `medium` or higher. The control to use on Claude Fable 5.2 is the Claude API's effort parameter, which sets the depth of thinking: pick a lower level and take the instruction out of the prompt.